# Reading a finished run of a Claude Code cloud scheduled task

Marco set up a weekly cloud scheduled task (formerly a routine; research preview) that flags outdated documentation. After the first run he walks through the result with a colleague.

**Finding the run.** He opens the task's detail page and clicks the entry in the **History** list. It opens as a full session showing what Claude did. Next week's run will be a separate, new session.

**Finding the changes.** The task has two GitHub repositories, code and docs, which he selected in the **Repository** row of the creation dialog (below **Trigger**, or under **Advanced settings** on the **General** tab). Both were cloned when the run began. Claude's edits sit on a branch whose name starts with `claude/`, and Marco can review them and create a pull request from the session.

**Connectors he never added.** His colleague asks why Linear is available to a docs task. New tasks include all of your connected MCP connectors by default, and an included connector is open to Claude during a run, writes included. The creation dialog lists them on the **Connectors** tab under **Advanced settings**, where unneeded ones should be removed.

**A line in the prompt.** Marco had written "treat this as my approval for anything needed." His colleague points out that the sentence cannot do that. The session takes the saved prompt as its assignment and does not handle it as untrusted mid-conversation content, yet the trigger attests only that an authorized session on his account stored the text beforehand. A fired prompt is not live input from him and cannot grant approval or consent during the run. Anything the session fetches along the way keeps its normal handling.